Workflows is a product of the legal AI company Harvey that turns complex legal tasks into end-to-end, interactive journeys. Users engage with a Harvey agent that guides the process in place of writing natural-language prompts. The agent proactively asks for input, asks follow-up questions, handles the heavy lifting behind the scenes and surfaces intermediate work product for review. Anthropic's case study calls Workflows particularly well suited to Claude's instruction-following capabilities, without naming a model version.